`office_metrics` is the object in a Claude API Get Skill Usage row that holds Office Agent activity for one skill, broken out by Office product. It has four sub-objects, each with a `distinct_session_skill_used_count`:

```json
"office_metrics": {
  "excel": { "distinct_session_skill_used_count": 0 },
  "outlook": { "distinct_session_skill_used_count": 0 },
  "powerpoint": { "distinct_session_skill_used_count": 0 },
  "word": { "distinct_session_skill_used_count": 0 }
}
```

Only explicit activations count as use. The number is approximate (typical error <2%) in date-range mode and null on aggregated rows where a distinct count cannot be computed. The endpoint needs a Claude Enterprise plan and the `read:analytics` scope.